**Does each person get 30 days from their next login? And can we extend it to 60?**

Neither. In a Claude Enterprise domain claim, where personal Free, Pro, and Max accounts on your verified domain migrate into the Enterprise workspace, the migration window runs 30 days from the date the admin initiates the claim. The deadline is one date shared by every account that the claim covers. It is not a rolling per-user timer, so someone who first signs in on day 20 has the same deadline as someone who signed in on day one.

Setting a custom deadline isn't supported, so you can't make it longer or shorter. The window is always 30 days.